`FORMS.md` and `REFERENCE.md` are additional Markdown files in a `pdf-processing/` Agent Skill, a directory of packaged expertise for Claude on Claude Platform. The first is a form-filling guide and the second is a detailed API reference. Files like these contain specialized guidance and workflows that go beyond the main instructions in `SKILL.md`. They belong to the instructions content type, whose strength, compared with code and reference resources, is flexible guidance.